**A credential for one plugin only**

Aiko curates a Claude Code plugin marketplace for a design agency. Nine plugins are freely downloadable, while the tenth is a zip in a vendor's registry that needs a token. She wants the token attached to that one download and does not want the token script firing every time someone refreshes the catalog.

Putting the authentication on the plugin's own entry in `marketplace.json`, beside `source`, does both. This needs Claude Code v2.1.238 or later. Claude Code sends `headers` set on an entry with that entry's download and with nothing else.

If Aiko uses `headersHelper` instead, a command that prints the headers as a JSON object, Claude Code runs it only when a user installs or updates that particular plugin by itself. By contrast, a helper on the marketplace's `url` source runs before each catalog fetch. An entry with `headersHelper` must also set `"strict": false`.